**A Windows host and the `/resume` list**

An SSH host running Windows doesn't qualify for resuming sessions from Claude Desktop, so `/resume` can't show the saved sessions there. Windows is only one example: either side of the SSH remote session, the device or the host, can fail to qualify, and the log is where an administrator looks for other causes. The message that the user sees is `Sessions on this host can't be listed.`